Some model upgrades on the Claude Platform pay off in cost alone, with no change in how many tasks get solved. Anthropic's upgrade measurements include such a case on a 478-problem subset of the SWE-bench Pro coding benchmark, run at shipped defaults and priced the way customers are billed. The solve rate held level while cost per solved task fell 14%. The step that produced this result was the move from Claude Opus 4.7 to Claude Opus 4.8.